**Tabs in a Claude Code mod's pane**

Tabs in a pane can be built as `Button` elements in a row. The mod, a Claude Code plugin with hook code, keeps the active tab in a module-level variable and draws that tab's content under the row. Each button uses `plain: true` and a hotkey such as `1` or `2`, and `dimColor` dims the tab that isn't open. In the JavaScript `ui.render` hook, with `let tab = 'one'` declared at module level:

```javascript
const tabButton = (name, label, hotkey) =>
  Button({
    key: 'tab-' + name,
    label,
    hotkey,
    plain: true,
    dimColor: tab !== name,
    onPress: () => {
      tab = name
      $.ui.invalidate('ui.render')
    },
  })
```